**Q: Timing cache-breaking changes around compaction saves money, fine. What happened to accuracy?**

The averages were close in Anthropic's August 2026 triage-agent test on Claude Sonnet 5 with the 5-minute prompt cache. The cache-breaking changes were a switch from low to default effort and one added tool. Three arms ran on August 24 with five sessions each: no changes, changes mid-session, and changes on the first request after the first compaction, the step that summarizes a long context. Each of the three averaged 14.2 of 20 labels. A fourth arm of six sessions, run August 25, made the changes on the request that triggered the compaction and averaged 14.7 of 20. Cost per session across the four arms ranged from $0.75 to $0.95 USD.